**How the advisor model learns what has happened so far**

An executor model on the Claude API never has to pass a summary or question as arguments when it asks a stronger model for guidance. The advisor model receives the conversation history automatically, so it sees the task along with each tool call and its result. This is why calls to the advisor tool (beta header `advisor-tool-2026-03-01`) are parameterless: the executor simply invokes `advisor()`.